**Q: First time running the Claude Tag gateway sample here! It's a FastAPI app, so I went looking for the interactive docs page at `/docs` and it isn't there. Did I break something?**

Nothing is broken. The sample in the GitHub repository anthropics/claude-tag-wif-gateway-sample turns off FastAPI's interactive documentation and OpenAPI routes on purpose. That covers three paths: `/docs`, `/redoc` and `/openapi.json`. They are disabled so that the gateway does not publish its list of routes.

An agent can still find out what the gateway offers. The discovery route, `GET /list-services`, returns the services that the calling agent's principal (the identity its token maps to in your system) may use.